Short-lived Claude API access tokens can be obtained by a Google Cloud workload in return for something it can already request: an identity token, signed by Google, for its attached service account. Anthropic checks that token itself, using standard OIDC (OpenID Connect) discovery for the issuer `https://accounts.google.com`. The exchange works after that issuer has been registered with Anthropic and the Google service account has been bound to an Anthropic service account. This arrangement is called Workload Identity Federation (WIF).